There are two ways to narrow a search for brand materials in the Brand Voice plugin for Claude Cowork. Supplying a company name makes the searches targeted to that company, and naming platforms restricts the search to only those platforms. Either one is typed as the optional argument after `/brand-voice:discover-brand`, whose hint shows both choices:

```
argument-hint: "[company name or platforms to search]"
```